Deng is a freelance web developer setting up a client's laptop. The client wants Claude to help examine website visits and paid ads, and Deng needs to know what pieces come with the add-on and where those pieces will run.

The add-on is Flai Google, a free, open-source plugin from FlaiData in the Claude marketplace for Google Analytics and Google Ads analysis. Under "What's included," its listing names two components, Ads and Analytics. Each carries the same label: "Runs on your computer." For Deng, this means that both Ads and Analytics run on the user's own machine, which in this case is the client's laptop. He can therefore tell the client that Flai Google brings two locally running components, one named Ads and one named Analytics, alongside an included item called `google-reporting`.